**The tool vanished after switching repositories**

Freelancer Ingrid connected a docs search tool to Claude Code while working in one client's repository. The next day she started Claude Code in another client's folder, and the tool wasn't there.

This is expected behavior for an MCP server, the kind of local or hosted service that gives Claude Code extra tools through the Model Context Protocol. When Ingrid ran `claude mcp add`, the confirmation ended with `to local config`. That wording means the server was registered to her in that project alone, so it isn't active when Claude Code starts in a different project. Local scope is the default.

Since she wants the tool for every client, she should add the server at user scope by passing `--scope user` to `claude mcp add`. User scope registers a server once for all her projects and keeps it available only to her.